**Sequence of a browser join: Zoom REST API plus Meeting SDK**

Pattern 3 of the guide "Retrieve Meeting Details and Subscribe to Events", in the partner-built Zoom plugin at anthropics/knowledge-work-plugins, describes a user-initiated runtime flow in three steps. This is the order in which its example code runs.

**Step 1, on the server.** The backend calls `GET /meetings/{meetingId}`, written in full as `https://api.zoom.us/v2/meetings/${meetingId}`, and sends its access token in an `Authorization: Bearer` header. From the reply it retains `id`, `password`, `topic` and `join_url`. With the meeting number and password in hand, it generates the SDK signature, a JWT (JSON Web Token).

**Step 2, in the browser.** The frontend imports `ZoomMtg` from `@zoom/meetingsdk` and preloads the SDK with `ZoomMtg.preLoadWasm()` and `ZoomMtg.prepareWebSDK()`. It then calls `ZoomMtg.init()` with `leaveUrl: window.location.origin`, `patchJsMedia: true` and `leaveOnPageUnload: true`. Only when initialization succeeds does it call `ZoomMtg.join()`. The excerpt below leaves out logging and error callbacks, and `credentials` holds the backend's response.

```javascript
ZoomMtg.preLoadWasm();
ZoomMtg.prepareWebSDK();

ZoomMtg.init({
  leaveUrl: window.location.origin,
  patchJsMedia: true,
  leaveOnPageUnload: true,
  success: () => {
    ZoomMtg.join({
      signature: credentials.signature,
      sdkKey: credentials.sdkKey,
      meetingNumber: credentials.meetingNumber,
      passWord: credentials.password,
      userName: userName,
      success: () => {
        subscribeToMeetingEvents();
      }
    });
  }
});
```

The join options are `signature`, `sdkKey`, `meetingNumber`, `passWord` and `userName`. The fourth is spelled with a capital W, unlike the `password` field that supplies its value.

**Step 3, after the join.** The `success` callback of `join()` calls `subscribeToMeetingEvents()`, the example's function that registers handlers through `ZoomMtg.inMeetingServiceListener()`. Those handlers receive events only for the specific meeting that the user joined.